**"Missing HCS services: HNS, vmcompute, vfpext" in Cowork on Windows**

An error like "Missing HCS services: HNS, vmcompute, vfpext" means the Virtual Machine Platform service stack isn't registered, so Cowork in Claude Desktop for Windows can't start even if Claude installed successfully. Check the feature and its services:

```powershell
Get-WindowsOptionalFeature -Online -FeatureName VirtualMachinePlatform
Get-Service vmcompute, hns
```

If the feature is disabled or the services are missing, re-enable it:

```powershell
Enable-WindowsOptionalFeature -Online -FeatureName VirtualMachinePlatform -All
```

Then use Restart, not shut down and power on, because with Windows Fast Startup enabled a shutdown cycle can leave the virtualization services uninitialized.